**Code review checklist for retry logic in an eval harness**

*Reviewing a PR that adds request retries to the runner for our Claude eval. What should I block on?*

Block on two things if the runner will be used for hill-climbing, meaning repeated rounds of changing the app and re-scoring it on a fixed eval. First, retries must back off, and the backoff needs jitter, a random variation in the wait between attempts. Second, retries must be counted. A loop that swallows a failed request and tries again without leaving a number behind hides what happened during the run. Verify both properties before round 1. `runner-scaffold.mjs`, the runner scaffold from the `/claude-api` eval workflows, asserts them by default, but a custom runner like the one in this PR needs the check done deliberately.